`upcoming_runs_at`, found in the `schedule` of a Claude Managed Agents scheduled deployment (beta), reports the exact times produced by the configured cron schedule. Real execution differs slightly because jitter is applied to distribute load. The jitter can be up to 15 percent of the interval between runs, with a minimum of 5 seconds and a maximum of 9 minutes. For a deployment that fires every 10 minutes, 15 percent of the interval is 90 seconds.